Ravi, an observability engineer, already runs an OpenTelemetry (OTel) collector, the service that receives metrics and logs. He has been asked to write the file that will point every developer's Claude Code at it, and he needs a starting shape.

The Claude Code ROI guide in anthropics/claude-code-monitoring-guide gives this example `managed-settings.json`:

```json
{
  "telemetry": {
    "enabled": true,
    "endpoint": "https://your-otel-collector.company.com:4317",
    "headers": {
      "Authorization": "Bearer ${OTEL_TOKEN}"
    }
  },
  "exporters": {
    "metrics": "otlp",
    "logs": "otlp"
  }
}
```

The `telemetry` block sets `"enabled": true`, names an `endpoint` on port 4317, and sends an `Authorization` header of `Bearer ${OTEL_TOKEN}`. The endpoint URL is a placeholder, so Ravi substitutes his own collector's address. The separate `exporters` block sets both `metrics` and `logs` to `"otlp"`. The guide then has the file deployed through an MDM solution or configuration management tool.